**Q: I'm reviewing a teammate's Workload Identity Federation rule for the Claude API and found this. What does it do, and what should I check?**

```text
claims.sub.startsWith("repo:acme-corp/") && claims.ref in ["refs/heads/main", "refs/heads/release"]
```

That is the rule's `condition`, a Common Expression Language (CEL) expression that has to evaluate to `true` for a JWT to be accepted. Its only variable is `claims`, the full decoded claim set, with nested objects available as nested maps. This example passes tokens whose `sub` starts with `repo:acme-corp/` and whose `ref` is one of the two listed values.

Review it as a security boundary: if it is `true` for more inputs than intended, it grants more access than intended. Also ask whether the static matchers (`subject_prefix`, `audience`, `claims`) could express the constraint, because they are preferred when they can.